A Python developer at a museum has two strings pasted into her notes, one beginning with `agent_` and one with `env_`. She copied them from the Claude Console after building an exhibit-research agent, and she isn't sure which argument each belongs in.

Both go into the call that creates a Claude Managed Agents session. Managed Agents is in beta, and the Python SDK method is `client.beta.sessions.create`:

```python
session = client.beta.sessions.create(
    agent="agent_01J8XkN5uT3vHpLqRfWdY2",
    environment_id="env_01K2mPsT7hNwR4jXuLvCqD8",
    title="My first session",
)
```

The `agent` parameter takes the agent ID, and `environment_id` takes the environment ID. The names are not symmetrical: the first is plain `agent`, while the second ends in `_id`. In this example, `title` labels the session "My first session". She swaps in her own two IDs and a title that suits the exhibit she is researching.